The Enterprise Admin API key serves Claude Enterprise organizations, the ones managed at `claude.ai`, and both the Admin API and the Compliance API accept it there. It doesn't expire. Changing it is something you do yourself, in three steps. Create a new key first. Next, point your program at that key and confirm that its calls succeed. Finally, delete the old key.